Anyone tracing how the Model Context Protocol (MCP) came to report tool input validation errors as Tool Execution Errors can read the accepted design in a Final, Standards Track proposal written by @fredericbarthelet and dated 2025-08-05. That proposal is SEP-1303. Because it is kept only as a record of what was accepted, it does not track later protocol changes, and an implementer checking today's rules should rely on the current MCP specification together with its changelog.